**"Page not found" at claude.ai/code/projects/browse**

A Pro, Max, or Ultra subscriber who gets "Page not found" at claude.ai/code/projects/browse is on an eligible plan, but Projects might not have been turned on by Anthropic for that account. That address is where you check for the button that creates a Claude Code project, which is in public beta. Besides those three plans, Team plans qualify, and so do Enterprise seats, with the **Lite** seat as the exception that can't create a project.